**A charge for Claude usage looks off to me. Anthropic runs the service, so Anthropic explains the bill?**

It's a reasonable guess from the name, but no. For Claude Models on Google Cloud (Anthropic managed), billing questions go to Google Cloud Support at https://cloud.google.com/support. "Anthropic managed" describes who runs the Claude API. Google Cloud handles access and billing, and you subscribe through Google Cloud Marketplace, where a Marketplace service named `anthropic-managed-claude.cloudpartnerservices.goog` attributes each project's usage to your subscription. Anthropic Support has a separate job in this offering: it takes matters about Claude itself, such as models, API errors, and rate limits.